**Create Workspace Member (Claude API)**

Create Workspace Member is the operation in the Claude API's organization Workspace Members resource that creates a member of a workspace. Its method is POST:

```
POST /v1/organizations/workspaces/{workspace_id}/members
```

The path is the same one that List Workspace Members uses, and only the HTTP method separates the two: List is GET and Create is POST. The single placeholder in the path, `{workspace_id}`, stands for the ID of the workspace.